Four tool names are all that an agent needs to know when it scans a session for live Claude Platform documentation access:

- `search_docs`
- `get_doc`
- `get_navigation`
- `get_api_endpoint`

The first two are the pair to use when the session offers them, and the last two come with the same server. Together they are the tools of the Claude Platform docs MCP server. A matching tool name counts only if `claude-platform` appears in the name of the server that provides it.